**Which commands write to a matter's `history.md` in `litigation-legal`, and how freely can I change it?**

Three commands are involved. In the `litigation-legal` plugin of the anthropics/claude-for-legal repository, `history.md` is the event log kept in each matter's folder. `/matter-intake` seeds the file, and after that `/matter-update` and `/matter-close` append to it. As for changes, the plugin's `matters/_README.md` describes the file as "Append-only in practice — treat past entries as record." New information belongs in a new entry, and whatever was logged earlier is left as it was written.